**Architecture decision record: model and platform for a fast coding agent**

**Context.** The team builds a coding agent in Managed Agents and wants fast mode, which raises output tokens per second by up to 2.5x at premium pricing with no change to intelligence or capabilities. Fast mode covers five models. Claude Fable 5.2, Claude Mythos 5.2, Claude Opus 5.6 and Claude Opus 5.5 have the status available on the platforms that support them, and Claude Opus 5 has the status research preview. No model is supported on every platform, so model and platform have to be chosen together. The team prefers the available status and wants Claude Opus 5.6.

**Options.** Managed Agents supports fast mode for Opus models only, which removes Claude Fable 5.2 and Claude Mythos 5.2. Four pairings remain:

| Platform | Model | Status |
| --- | --- | --- |
| Claude API | Claude Opus 5.5 | Available |
| Claude API | Claude Opus 5 | Research preview |
| Claude Models on Google Cloud (Anthropic managed) | Claude Opus 5.6 | Available |
| Claude Models on Google Cloud (Anthropic managed) | Claude Opus 5.5 | Available |

**Decision.** Run Claude Opus 5.6 on Claude Models on Google Cloud (Anthropic managed), with `speed: "fast"` set on the agent's model object.

**Rejected alternative.** Claude Models on Google Cloud (Google managed) has fast mode for Claude Opus 5.6, but only through the Messages API. It would suit a direct Messages API integration and does not suit this agent.

**Consequences.** Fast Claude Opus 5.6 keeps the workload on Google Cloud. If the agent later has to run in fast mode on the Claude API, its model must change, and Claude Opus 5.5 is the choice with available status there.